# Decision guide: editing a generated file in anthropic-sdk-python

Hand edits to generated files in the Anthropic Python SDK survive regeneration, because new generator output is merged with them. The merge can conflict, though, and the repository's CLAUDE.md states the rule this way: "Where the lines go matters, not how many." The questions below apply that rule.

**Do you know who wrote the line?** If not, compare the file with the generator's own output. Take the SHA from the latest `Stainless-Generated-From` commit trailer, then run:

```sh
git fetch origin <sha>
git diff <sha> -- src/anthropic/resources/messages/messages.py
```

Anything present only on your side is custom code. A line that exists in the generated commit is the generator's, and a fix to it probably belongs in the generator.

**Would the edit change lines the generator writes?** A method's parameters and the way it builds the request are examples. Such a change is likely to conflict the next time the OpenAPI spec changes.

**Would the edit only add lines?** A new method, or a block inside a method body, is usually fine even when it is large. CLAUDE.md points to `AsyncWork.poller` and `AsyncWork.worker` in `resources/beta/environments/work.py`. Both are whole hand-written methods placed after the generated ones, and they keep their `lib/` imports inside the method body.

**Are you about to label the addition?** CLAUDE.md rules out provenance comments, meaning comments that mark code as hand-written or mention Stainless. Do not add one. If the block you are already editing contains one, remove it.